A developer at a trade association already captures live audio from regular Zoom calls. Now the association wants the same for its monthly online seminars, and she is searching the incoming payload for a webinar-specific ID field.

The field to read is the one she already uses. According to the `zoom-rtms` skill in the partner-built Zoom plugin for Claude, the payload ID for webinars in Zoom Realtime Media Streams (RTMS) is `meeting_uuid`, the same field as for meetings. The skill's product table flags it with "(same!)". The app type is also shared, since both products use a General App.

What changes is the pair of webhook events. Webinars use `webinar.rtms_started` and `webinar.rtms_stopped`, where meetings use `meeting.rtms_started` and `meeting.rtms_stopped`. She adds the two webinar events to the ones her backend handles and keeps reading `meeting_uuid` from the payload.